**Q: I always assumed giving Claude Tag AWS access meant handing over an access key. A colleague says there's a keyless way. What are the options?**

Your colleague is right. The stored-key option in Claude Tag is an AWS SigV4 credential. The alternative is an AWS role connection, where Claude signs in to an IAM role in your account with a short-lived identity token and calls AWS with that role's permissions, so no access key is stored in Claude. The role's trust policy decides which tokens to accept. With either option, Claude calls AWS using `curl`, an AWS SDK, or the AWS CLI. The role connection has conditions: it works only in agent sessions such as a Slack channel, and roles in AWS GovCloud (US) or AWS China can't be connected.